# Migration guide: moving an accumulated Claude stream from sync to async in Java

Suppose a command-line tool written with the Anthropic Java SDK prints Claude's reply as it streams and also needs the finished `Message`. It uses `MessageAccumulator`, a helper that records stream events and assembles them into a `Message` like the non-streaming API's. In both versions below, `client` is an `AnthropicClient` and `createParams` is a `MessageCreateParams`.

## Before: synchronous client

The synchronous `createStreaming` call yields a `StreamResponse<RawMessageStreamEvent>`, opened in try-with-resources. A `peek()` step passes every event to the accumulator, and two `flatMap` steps narrow the events down to text deltas, the fragments of text to print.

```java
MessageAccumulator messageAccumulator = MessageAccumulator.create();

try (StreamResponse<RawMessageStreamEvent> streamResponse =
         client.messages().createStreaming(createParams)) {
    streamResponse.stream()
        .peek(messageAccumulator::accumulate)
        .flatMap(event -> event.contentBlockDelta().stream())
        .flatMap(deltaEvent -> deltaEvent.delta().text().stream())
        .forEach(textDelta -> IO.print(textDelta.text()));
}

Message message = messageAccumulator.message();
```

## After: asynchronous client

```java
MessageAccumulator messageAccumulator = MessageAccumulator.create();

client.async().messages()
    .createStreaming(createParams)
    .subscribe(event -> messageAccumulator.accumulate(event).contentBlockDelta().stream()
        .flatMap(deltaEvent -> deltaEvent.delta().text().stream())
        .forEach(textDelta -> IO.print(textDelta.text())))
    .onCompleteFuture()
    .join();

Message message = messageAccumulator.message();
```

## What changed

| Concern | Synchronous | Asynchronous |
| --- | --- | --- |
| Entry point | `client.messages()` | `client.async().messages()` |
| Reading events | `stream()` inside try-with-resources | A callback given to `subscribe()` |
| Feeding the accumulator | `.peek(messageAccumulator::accumulate)` | `messageAccumulator.accumulate(event)` inside the callback |
| Before `message()` | The try block finishes | `.onCompleteFuture().join()` waits for the end |

Keep the `join()` step when you migrate. Async streaming doesn't block the current thread, so that call is what makes the code wait for the stream to end before it asks for the `Message`.